MBE mode, the multiple-choice mode of the bar-prep-questions skill in Anthropic's claude-for-legal law-student plugin, distributes questions toward the student's weak subjects. The weighting has a limit: it operates only within the subjects actually tested on the student's exam. The skill's example is a profile in `~/.claude/plugins/config/claude-for-legal/law-student/CLAUDE.md` that says the student is weak on Evidence and Civ Pro, in which case 60% of questions come from those two.